**Can Chatbase agents do anything besides answer questions, like handle a refund?**

They can take direct actions. Chatbase, an AI customer support platform that uses Claude, connects to business systems through APIs, and those integrations let its agents act on a customer's request. Stripe is the example in Anthropic's case study: through that integration, an agent can check order status, check invoices and process refunds. For sensitive operations, human oversight is available as an option, so a company can keep a person involved when, for instance, a refund is being processed.